To find out whether a setup is ready for the Claude API's P-384 certificates, test it with the exact client, proxy, and TLS configuration that it uses to reach Claude. Point that configuration at `https://code.claude.com/docs`, since the address uses P-384. Should the handshake break with an error like `wrong curve`, turn on TLS 1.3, the recommended option and a future Claude API requirement. The alternative is to enable the P-384 curve, `secp384r1`.